The sandbox containers behind the Claude API's code execution tool also host the scripts that Claude writes to call your tools. Data in those containers, execution artifacts and outputs included, is kept for up to 30 days. Inside them is an opinionated Python environment tuned for Claude, and Anthropic manages the containers, executes the code and handles secure tool call communication. This managed version of sandboxed execution is Anthropic's programmatic tool calling, available on select models with `code_execution_20260120` or a later tool version.